An operations engineer at a logistics company turns on a setting so that stored logs show what staff ask Claude. The next morning he finds the same typed text in the general log search tool that his collector also feeds, and he suspects a bug.

This is how the OpenTelemetry export of Claude Desktop on third-party (3P) behaves. Its records identify the user. With content capture on, which the `otlpContentCapture` key controls, the records also hold content such as what people type and what Claude answers. That content does not go only to the file exporter or S3 exporter that he added for storage. The other exporters in the OpenTelemetry Collector's logs pipeline receive it too.

Before enabling a capture category such as `userPrompts`, he can read the `exporters` list of the logs pipeline to see every destination that will get the content.